**Is there one official prompting reference for Claude?**

*I keep finding scattered prompting tips. Does Anthropic have a main reference, and does it cover Claude Haiku 4.5?*

Yes. Anthropic's "Prompting best practices" page is the prompt engineering reference for current Claude models, including Claude 4.6 and later models and Claude Haiku 4.5. It has three parts. Model-specific guidance tells you where a single model behaves differently and what to change in your prompt. General techniques cover general principles, output and formatting, tool use, thinking, agentic systems, and capability-specific tips. Migration considerations explain what to change in prompts written for earlier generations of Claude. For capability comparisons, use "Models overview", and for API changes between models, use "Migration guides".